`anthropic[aws]` is the Anthropic Python SDK's pip extra for Claude Platform on AWS, not for Amazon Bedrock. It supplies the dependencies of `AnthropicAWS`, a beta client that takes its workspace ID from the `workspace_id` constructor argument or from the `ANTHROPIC_AWS_WORKSPACE_ID` environment variable. Bedrock has a separate extra, `anthropic[bedrock]`, which goes with the `AnthropicBedrockMantle` and `AnthropicBedrock` clients.

```bash
# Claude Platform on AWS
pip install "anthropic[aws]"

# Amazon Bedrock
pip install "anthropic[bedrock]"
```